**Why a response arrives as structured data instead of simple text**

If a Claude API response about a document contains source information attached to each claim, and not just a plain answer, that is the expected result of a setting on the document block. Claude has been told to track where it finds information, and it reports those locations in structured form together with its statements. The setting is `"citations": {"enabled": True}` (Python syntax), which turns on the citations feature.